Something odd happened overnight with a plant nursery's ordering agent: it produced a restock list twice as long as usual. The developer's own logs hold only the start time and the final list, which explains neither the steps the agent took nor how much the run consumed.

Claude Managed Agents answers both questions without more home-made logging. The session viewer in the Claude Console shows what an agent did, and per-session usage totals show what it used. The developer opens the overnight session in the viewer to follow the agent's activity up to the long list. She then sets that session's usage totals beside those of an ordinary night to see whether it used more than normal.